**Pre-launch checklist: a sales-forecast feature on the Claude API**

The feature uses `claude-opus-5-6` with two tools. One is code execution, Anthropic's server-side sandbox in which Claude runs the forecasting code. The other is `search_database`, a user-defined tool that our own server executes to look up product details. Tick each item before release.

- [ ] **Inputs are in a supported format.** Data uploads for code execution can be CSV, Excel (.xlsx or .xls), JSON or XML. Text files such as .txt, .md, .py and .js are accepted too, which covers our notes on seasonal effects.
- [ ] **The method fits the installed stack.** The container runs Python 3.11 and includes pandas, numpy, scipy, scikit-learn and statsmodels. Charts can be drawn with matplotlib or seaborn. Nothing further can be installed at runtime.
- [ ] **The job fits the machine.** Test the largest customer's history against 1 CPU, 5 GiB RAM and 5 GiB disk.
- [ ] **Reuse respects the container lifetime.** A container can serve multiple requests and persists for 30 days, so a quarterly rerun should not count on finding last quarter's files.
- [ ] **Finance knows which price applies.** This feature uses neither web search nor web fetch, the tools that make code execution free when used with it. Our organization therefore gets 1,550 free hours per month, then pays $0.05/hour.
- [ ] **Lookup failures are visible to the model.** When `search_database` fails, the tool result sets `"is_error": true` and explains the failure, for example "Unknown product code." Claude, here Claude Opus 5.6, will typically acknowledge such an error and either change approach or ask for clarification.